`OnlyThisStacksAnthropicRoles` and `NoAnthropicRoleUnderAPath` are two deny statements in the policy of a customer-held Amazon S3 bucket set up with Terraform for Enterprise Frontier Safeguards (EFS). Both deny `s3:*` on the bucket and its objects. The first refuses roles named `anthropic-efs-*` in any account, except those in the bucket's own AWS account matching `anthropic-efs-<role_digest>-*`, where `role_digest` is 20 characters derived from the organization id, user profile ID and bucket name. The second refuses any such role that sits under an IAM path, using the pattern `role/*/anthropic-efs-*`.